**The `ask` button in Claude Code's diff dialog**

The `ask` button attaches one file's diff to your next prompt in Claude Code. In the diff dialog, which `/diff` opens above the prompt in the classic renderer, you reach it from inside a file's diff in the `Current` view, the view of the working tree. Select the file and press Enter to open its diff, press Tab until `ask` is highlighted, and then press Enter. The prompt you send next carries that file's diff.